Weekend scores for a youth football league live in a desktop spreadsheet, and a parent volunteer built an agent on Claude Sonnet 5 to update the standings. It often fails to select exactly the cell it needs, and her handler implements only whole clicks and typing.

Claude's computer use tool, which lets Claude control a desktop through screenshots, mouse, and keyboard, includes finer controls for this. `left_mouse_down` presses the left button and `left_mouse_up` releases it, as separate actions. For spreadsheets, these fine-grained mouse actions and modifier-key combinations are the way to select individual cells.

Because her application runs every call that Claude makes, she implements both actions and modifier keys in the handler and mentions them in the prompt. Complex spreadsheet operations might still take Claude Sonnet 5 multiple attempts, so she allows retries and checks the standings before sharing them.